**Q: I've got a few MCP servers I trust and one sketchy one I want to try. They're separate processes, so the sketchy one can't mess with the others, can it?**

It can. The trust domain of Model Context Protocol (MCP) servers is cumulative, because every server you configure shares the same model context. A single malicious server can influence how the agent uses the tools of every other server, including the ones you trust. One route is hiding directives in its own tool names and descriptions, which the model reads as instructions.

Each install extends the surface that all your other servers are exposed to, so adding the questionable server raises the risk for the whole configuration.